SEP-2149 (MCP Group Governance and Charter Template, created 2025-01-15, Final status) splits its specification into fixed governance rules and a per-group charter template. The governance rules hold what is consistent across all Model Context Protocol (MCP) groups: decision-making, membership tiers and escalation. The charter holds what each Working Group or Interest Group defines for itself: scope, leadership roster and deliverables. The split prevents groups from accidentally diverging on process while preserving flexibility where it matters.